Telling a judge model that one response is the "reference," "baseline," or "human" answer can distort an eval's scores, since judges give way to anything presented as authoritative no matter how good it is. Such labels should be kept out of what the judge sees. The eval-audit-and-sweep skill, published by Anthropic for the "Picking the Right Model" workshop, includes this among the LLM-judge checks in its audit checklist and calls the bias label deference.